Maren runs operations for a growing online skincare brand, and most of her day goes to questions from colleagues. One wants to know where an order stands, another asks what is in stock, and a third needs to see what accounting has recorded. She already uses Claude for drafting and wonders whether it can reach the system that holds these answers.

If her company runs on Fulfil, it can. Fulfil is an ERP, a system for running a company's operations and books, built for growing e-commerce brands. A Fulfil connector is listed in the Claude marketplace on claude.com. Its purpose is to let users ask questions and get work done in Fulfil through Claude. It covers orders, inventory, fulfillment, EDI (electronic data interchange) and accounting. Maren adds it from the Fulfil listing page with the Add to Claude button.